Corrected email mappings in PingOne or PingFederate do not reach people already provisioned in a Claude Enterprise or Console organization if only incremental SCIM syncs run. Those existing records keep their old values until the provisioning cycle fully restarts. PingFederate admins start that from the outbound provisioning channel, while PingOne admins run a full provisioning cycle and may have to turn provisioning off and back on. Hold off on login retries until the provisioning logs show the new email values, which confirms the full re-sync worked.